The `Image` element of a Claude Code mod, which draws a PNG or raw pixels, appears as an actual picture in three terminals: kitty 0.28 or later, Ghostty, and iTerm2 3.5 or later. Drawing in iTerm2 also requires Claude Code v2.1.305 or later. Any other terminal shows the element's `alt` text, dimmed, in place of the picture. Even a supported terminal falls back to `alt` text in some cases, such as a session inside GNU screen or a background session.